**Q: I administer a server that people use for Claude Desktop SSH remote sessions. Where do session transcripts end up, and can I assume that everything Claude Code writes stays under `~/.claude/`?**

Claude Code's own data, including session transcripts, is stored on the host in the SSH user's `~/.claude/` folder and `~/.claude.json` file.

Don't assume that's the full footprint. MCP server logs go to a cache folder, such as `~/.cache/claude-cli-nodejs/` on Linux, and temporary files can go to `~/.ccd/t/` on Linux or macOS hosts. Claude Code and the programs that it starts, such as MCP servers, can also write elsewhere in the SSH user's home directory.